**`differentiation.json` in the k12-lesson-differentiation skill**

`differentiation.json` is the common baseline file in Anthropic's k12-lesson-differentiation skill, published in the GitHub repository anthropics/k12-teacher-skills. The skill adapts an existing lesson into tiered versions, and this file underlies all four documents it produces: the teacher plan and the three tier documents. The skill has Claude write the file at Step 5a. That step applies on every output path, and it comes before any of the four documents exists.